Asana's AI agents were designed to operate inside the Work Graph, the company's existing model that links tasks, projects, goals, and conversations. When Asana started building the agents, it decided against adding new context structures for AI. The agents would have defined roles, be assigned tasks, read and write messages, and show up in activity feeds alongside human collaborators, with additional safeguards around what they can access and share.